**Returning custom tool output to a Claude Managed Agents session in C#**

*Tool ran in my process. How does the agent get the result? And what if it's an empty string?*

Send a `BetaManagedAgentsUserCustomToolResultEventParams` event to the session. `CustomToolUseID` takes the ID of the `BetaManagedAgentsAgentCustomToolUseEvent` you are answering, `Content` holds the output in a `BetaManagedAgentsTextBlock`, and `IsError` says whether the tool failed. For null or empty text, substitute the placeholder "(no output)".

```csharp
Task SendResult(BetaManagedAgentsAgentCustomToolUseEvent call, string text, bool failed) =>
    client.Beta.Sessions.Events.Send(session.ID, new()
    {
        Events =
        [
            new BetaManagedAgentsUserCustomToolResultEventParams
            {
                CustomToolUseID = call.ID,
                Content = [new BetaManagedAgentsTextBlock { Text = string.IsNullOrEmpty(text) ? "(no output)" : text }],
                IsError = failed,
            },
        ],
    });
```

These beta types are in `Anthropic.Models.Beta.Sessions.Events`. The ID field on a result is `CustomToolUseID`, while approval confirmations use `ToolUseID`.